In a turn-based strategy game, Claude plays the rival general through tools like "move army" and "build fort." The rules allow one action per turn, yet the developer sometimes gets several tool calls back in one reply. Her patch keeps the first call and throws the rest away.

The Claude API has a direct control for this. Parallel tool use means Claude calling more than one tool at once, and the ability to disable it was added on October 3, 2024. In the request, set `disable_parallel_tool_use: true` inside the `tool_choice` field; it belongs in that field rather than beside it. Claude then uses at most one tool. "At most" includes zero, so the game loop should still handle a reply that contains no tool call.